**Q: I've configured single sign-on for Claude Desktop's gateway provider before. Is the Bedrock proxy sign-in a new format to learn? And can we avoid the browser?**

The format carries over. In Claude Desktop on 3P (third-party inference), `inferenceIdpOidc` configures identity provider sign-in for a proxy in front of Amazon Bedrock. It takes the same fields as the gateway provider's `inferenceGatewayOidc`, and you register the identity-provider application the same way.

To sign users in through the OS identity broker instead of the browser, set `inferenceIdpAuthFlow` to `broker`. The broker flow works with Microsoft Entra ID only, so an Okta deployment can't use it. Identity provider sign-in as a whole requires Claude Desktop 2.7032.0 or later.